**We reach Claude Opus 5.5 through our Google Cloud project. Is fast mode an option there, or would we have to call the Claude API directly?**

It is an option if you use the Anthropic-managed offering. Fast mode for Claude Opus 5.5 became available on Claude Models on Google Cloud (Anthropic managed) on October 22, 2026, the day that platform launched. That platform is the Claude API operated by Anthropic and reached through your Google Cloud project, with Google Cloud IAM controlling access and Google Cloud Marketplace handling billing.

Check which offering your project uses. The October 22 announcement covered the Anthropic-managed one and did not mention Claude Models on Google Cloud (Google managed). It also named one model, Claude Opus 5.5.